Around 20 companies under coverage means that, during earnings season, one analyst cannot be on every call. Much of the other work is also manual and repetitive: coordination among several parties, or keying in identical data over and over. This is how Anthropic and Rogo frame the problem for their on-demand webinar on long-running agents, titled "Building Long-Running Agents for Finance with Rogo and Claude".